**Declaring web search and recognizing its calls**

To give a model web search in a Claude API beta Messages request, the tool definition needs two values: one that picks a version and one that identifies the tool. The version goes in `type`, with `"web_search_20250305"` and `"web_search_20260209"` as two examples. The identifier, which is how the model calls the tool and how it shows up in `tool_use` blocks, is `name: "web_search"` for both of those versions.

```json
{"type": "web_search_20260209", "name": "web_search"}
```